**Stopping an MCP Inspector load run early**

*If I Ctrl+C a long `--load` run, do I lose all the numbers?*

No. When a `--load` run in the MCP Inspector CLI (the mode that calls a server repeatedly and concurrently) is interrupted, it first prints the latency and error-rate summary of the calls that completed, then exits with code `130`. SIGTERM has the same effect as Ctrl+C.

Like every non-zero exit, this one writes a single JSON error line to stderr, and its `code` is `interrupted`. A wrapper script can therefore tell a stopped run (`130`) from a run that breached a threshold or baseline (`10`) or completed normally (`0`).